**Our internal npm registry only speaks http. Will that work for a Claude Code plugin?**

It works only for users who have that registry as their own default npm registry. In an `npm` plugin source in a Claude Code marketplace's `marketplace.json`, the `registry` URL must use `https` unless it is the installing user's default npm registry. With any other `http` registry, the install fails before npm contacts it.

The same condition covers a tarball link in the `package` field. A link over `http` is refused unless it points at the installing user's own default npm registry. Because the exception depends on who is installing, one marketplace entry with an `http` address can succeed for a teammate whose default registry matches and fail for another whose default is different.